The marker "— pending [custodian]" appears on an account's comparison rows only when no connected system returned its titling and beneficiary and the advisor has not provided them either. In that case Claude states where the data would normally come from, invites the advisor to paste or upload the household's account list or titling, and moves on to the brief without waiting. One unavailable system is not enough to trigger it: a value from another system is used with that system named. Anthropic's estate-and-tax-brief skill (Claude for Financial Advisors) calls this rule the Connector Placeholder Convention.